Model access in Amazon Bedrock is the account setting that must be enabled before Claude in Amazon Bedrock (the Messages API on `bedrock-mantle`) can be called. Amazon Bedrock sets access criteria for each Claude model individually, so enable access for every model that you intend to use. The other listed prerequisite, an installed and configured AWS CLI, is optional. It helps with credential management, and you can proceed without it.